**`statuses[]` in List Session Threads**

`statuses[]` is an optional query parameter of List Session Threads, the beta Managed Agents endpoint of the Claude API that lists a session's threads. It restricts the result to threads that have one of the given statuses. Its values, of type `BetaManagedAgentsSessionThreadStatus`, are `"running"`, `"idle"`, `"rescheduling"` and `"terminated"`. Repeating the parameter supplies several statuses, and omitting it returns threads of every status.

```
GET /v1/sessions/{session_id}/threads?statuses[]=running&statuses[]=idle
```